**Storage destinations** is where you connect a storage destination to your organization when a Claude Console workspace will use customer-owned storage. Make that connection before attaching a customer-managed key (CMEK), the key you hold for Anthropic to encrypt your data with. For a workspace on Anthropic-managed storage, setup is complete once you have selected the key on the Data retention page and saved.